**Narrowing a Salesforce search by field group and object**

To restrict a Salesforce text search to one group of fields, add an `IN` clause with `ALL FIELDS`, `NAME FIELDS`, `EMAIL FIELDS`, `PHONE FIELDS` or `SIDEBAR FIELDS`. To control which objects and fields come back, add `RETURNING` followed by one or more object specifications, for example:

```
FIND {acme west} IN NAME FIELDS RETURNING Account(Id, Name WHERE Industry='Tech' ORDER BY Name LIMIT 10)
```

Optional `WITH ...` and `LIMIT n` clauses may follow. These pieces make up SOSL, whose full pattern, `FIND {term} [IN searchGroup] [RETURNING objSpec[, ...]] [WITH ...] [LIMIT n]`, is documented in the `salesforce-api` skill of Anthropic's claude-tag-plugins repository.